**Q: Halve the prompt, halve the wait on Claude API calls. Right?**

That can't be assumed. The benefit depends on which portion of the wait a shorter prompt touches in your particular code. `/claude-api latency-optimize` approaches the question through its Input tokens lever and answers three things for your application: what the prompt currently contains, which pieces could be removed, and what part of the total wait the removal would move.

Any cut it suggests is still a proposal. It becomes a win only when your eval shows that quality held and a timing shows the wait fell on this workload, with the old and new prompts timed side by side in the same run, on the same tasks, from the same client.